Faster contract signing is the first benefit claimed in the Claude marketplace listing for one e-signature plugin. The listing adds three more: users can keep an eye on agreements that have not yet been signed, reuse their standard templates instead of beginning from nothing, and keep their signed records in order. The plugin described this way is Lumin, which connects to Claude.